Only the `auto` and `none` types of `tool_choice` can be used on Claude Fable 5.2, Claude Mythos 5.2, Claude Fable 5.1, Claude Mythos 5.1, Claude Opus 5.6, Claude Opus 5.5, Claude Sonnet 5.6 and Claude Sonnet 5.5. With `auto`, Claude decides whether to use a tool, and with `none` it cannot use any. The Claude API's other two types, `any` (at least one tool) and `tool` (one named tool), produce a 400 on these eight models. That failure also occurs when the request goes to `count_tokens` or is sent through Batches.